Which models can chain tool calls in code on Microsoft Foundry (hosted on Anthropic) or Claude Models on Google Cloud (Anthropic managed)? The answer is the same for both. Claude Fable and Claude Mythos each qualify at versions 5, 5.1, and 5.2. Claude Opus qualifies at 4.5, 4.6, 4.7, 4.8, 5, 5.5, and 5.6, Claude Sonnet at 4.6, 5, 5.5, and 5.6, and Claude Haiku at 5.5. All of them support programmatic tool calling in the Messages API, given code execution tool version `code_execution_20260120` or later.